Ten prospects is the number a business owner will actually read before judging whether a list is any good, according to the output template of the lead-finder skill in Anthropic's Small Business plugin. For that reason Claude is told to put the top 10 in chat under "Start with these", in this shape:

```
1. **<Company>** — <size, location> · <the signal, with date and source>
   <Contact name, title, how to reach them>
```

The signal is the trigger that explains why the company is worth contacting now.